**Reference card: Claude PDF support, platform by platform**

Seven platforms offer Claude's PDF support, and its status is stable on each. They differ in how the file may be supplied. A PDF is sent in a `document` content block whose source is a URL, base64-encoded data, or a `file_id` obtained by uploading to the Files API.

| Platform | Status | Condition on sources |
| --- | --- | --- |
| Claude API | Stable | None listed |
| Claude Platform on AWS | Stable | None listed |
| Claude Models on Google Cloud (Anthropic managed) | Stable | None listed |
| Claude Models on Google Cloud (Google managed) | Stable | Base64 only |
| Amazon Bedrock | Stable | Base64 only |
| Amazon Bedrock (bedrock-runtime) | Stable | Base64 only |
| Microsoft Foundry | Stable | `file_id` needs a Hosted on Anthropic deployment |

**Similar names.** Claude Platform on AWS is a separate entry from the two Amazon Bedrock entries, and only the Bedrock ones carry the base64 restriction. Google Cloud splits the same way: the restriction belongs to the Google managed variant.

**Request size.** The maximum is 128 MB on the first-party Claude API, and the figure varies by platform, so it should not be assumed for the other rows. It applies to the full payload, meaning the PDFs plus anything sent with them. Referencing a large PDF by `file_id` keeps the payload small, but that route is closed on the three base64-only platforms.

**Data retention.** PDF support is eligible for zero data retention (ZDR). The eligibility has one stated exception: Covered Models are subject to restrictions.